**After running Claude Code's `/terminal-setup`, I noticed GPU acceleration is off in my VS Code settings. I thought the command only added a keybinding. Can I revert it?**

The command does more than add the Shift+Enter binding. In VS Code, Cursor, and Devin Desktop, `/terminal-setup` also updates two editor settings. It sets `terminal.integrated.gpuAcceleration` to `"off"` to prevent garbled text in the integrated terminal, and it sets `terminal.integrated.mouseWheelScrollSensitivity` for smoother scrolling in Claude Code's fullscreen mode.

To undo the GPU acceleration change, set the value back to `"auto"` and reload the editor window:

```json
"terminal.integrated.gpuAcceleration": "auto"
```